# Questions and answers on operating the Claude Tag gateway sample

These answers concern the reference gateway in the GitHub repository anthropics/claude-tag-wif-gateway-sample, which validates Claude Tag identity tokens and maps each token's subject to a principal through a config file.

**Can the root route serve as an open health check?**
It cannot. A probe to `GET /` or `POST /` without a token gets 401. For callers with a token, the route ignores the body, forwards nothing, and reveals nothing beyond what `GET /list-services` already offers.

**Why do our own agents show up as `organization_not_in_config`?**
One cause is the control subject, the entry for the reserved test agent used by the console's connection check. As long as it holds the example config's placeholder organization ID, your own unmapped agents log that reason. Replace it with the Control subject from the **Connect a gateway** dialog.

**Do our pinned agents tell the gateway which organization is ours?**
Other entries under `principals` do not count as naming an organization. If the config has neither a control subject nor an `organization_principals` entry, all unmapped agents log `unmapped_subject`.

**Is a subject logged as `unmapped_subject` safe to pin?**
The logged reason does not settle that, because it only compares the subject with your config. Pin a subject from the authorization log only when it starts with your organization's Subject prefix, `wimse://identity.anthropic.com/org/<YOUR_ORG_ID>/agent/`, whatever reason accompanies it.

**Will Anthropic catch a configuration mistake?**
According to the sample's README, Anthropic does not review your configuration. The connection check and your own verification are the safeguards.